**Q: I want to put Zoom meetings inside my native Android app. Is there anything in Anthropic's plugin repo that helps Claude with that?**

Yes. The partner-built Zoom plugin in Anthropic's GitHub repository anthropics/knowledge-work-plugins includes a skill named `zoom-meeting-sdk-android`, found at `partner-built/zoom-plugin/skills/meeting-sdk/android/SKILL.md`. It is meant for building native Android apps that embed Zoom meetings using the Zoom Meeting SDK for Android. The file's own instruction reads: "Use this skill when building Android apps with embedded Zoom meeting capabilities." The Zoom plugin as a whole is a Claude plugin for planning, building and debugging Zoom integrations, and this skill is its Android Meeting SDK piece.